**Q: If I approve a ticket-deflector draft and add something like "and I'll pay for the repair if the warranty falls through," does that promise get put into the email to the customer?**

No. The refund-denial example for the ticket-deflector skill in Anthropic's Small Business plugin covers this situation. Its owner approves the draft with "Good. Send it, and if the claim gets denied I'll eat the repair cost." The example treats the second half as a new commitment the owner has just made, one that applies only if the manufacturer warranty claim is denied. That commitment stays out of the customer email and is recorded in the HubSpot note on the customer's contact, so it is available if the claim is later denied.